The `anthropic_workspace` resource of the Anthropic Terraform provider has four read-only attributes. Alongside `compartment_id`, they are `id` (the ID of the Workspace), `created_at` (an RFC 3339 datetime string for its creation) and `archived_at` (an RFC 3339 datetime string for its archiving, or `null` if the Workspace is not archived). An existing workspace can be imported with `terraform import`, giving the resource's name in the configuration, here `example_workspace`, and the workspace ID:

```shell
terraform import anthropic_workspace.example_workspace '<workspace_id>'
```